**Q: I added `Skill` to my Claude Code subagent's `tools` list so it would start out knowing our conventions skill. Is that the right way to do it?**

No. Preloading is the job of a different frontmatter field, `skills`. Put the skills you want there instead of listing `Skill` under `tools`. Claude Code loads them into the subagent's context at startup, and it injects each skill's full content, not just its short description.

The `skills` field is a preload list and doesn't restrict what the subagent may use. Project, user, and plugin skills that you left off the list remain available, and the subagent can invoke them through the Skill tool.